**Weeks after the last detach, the status looks the same**

An unchanged status long after you detached your Amazon S3 bucket from every workspace is expected with Enterprise Frontier Safeguards (EFS), which is in beta. Time has no effect on it; it takes a re-attach or a delete of the External Storage (the record Anthropic keeps of the bucket). Anthropic's access and the bucket itself must survive until such a delete completes. Organizations unable to perform the delete should consult their Anthropic account team before revoking access. In the Claude Admin API, this status is `draining`.